A postdoc in cell biology has used AI for months in a scattered way: a rewritten paragraph here, a quick question there. She wants something organized that changes how she approaches her research, and she has one free afternoon to give it.

AI Fluency for Scientists (beta), a course on Claude Academy, fits that gap. It is a structured program that teaches how to approach one's work in an AI-fluent way. The course has 40 lessons and takes about 3 hours in total, so the afternoon is roughly enough. Two conditions are worth knowing before she starts. The course is labeled beta, and it offers no completion badge, so she should not expect one after finishing the last lesson.